Operating expenses do not always reduce to price times volume, so their variance can be sorted by type of spend instead. Salaries, benefits, payroll taxes and recruiting are headcount-driven. Hosting, transaction fees, commissions and shipping are volume-driven. Travel, events, professional services and marketing programs are discretionary. Rent, insurance, software licenses and subscriptions are contractual/fixed. Severance, legal settlements, write-offs and project costs are one-time or non-recurring. Spend shifted between periods vs plan counts as timing/phasing. The variance-analysis skill in Anthropic's finance plugin names this six-part method spend category decomposition.